A strict enum that rejects unfamiliar group names is risky when parsing Security posture results from Claude Platform's Compliance API, because new groups can be added. An unrecognized name should simply become its own group. The ten known ones are `healthy_adoption`, `capabilities`, `data_privacy`, `identity_access`, `connectors_integrations`, `chats_desktop_mdm`, `cowork_desktop_mdm`, `cowork_admin_console`, `claude_code_managed_settings` and `claude_code_admin_console`. Each control reports its group in the `section` field.